**Is it fine to give an agent a broad admin key if it's in a vault?**

*The only key I have for our shop backend can read all orders. I planned to store it in a vault and rely on the Managed Agents settings to rein it in.*

Reduce the key's permissions first, and do it at the service that issued the key. The security settings in Claude Managed Agents (beta) place no limit on what a key is permitted to do.

Consider a script the agent was tricked into running. The risks are that it sends the agent's key to an outside host, or uses the key to read every customer's orders. Vault-stored credentials, limited networking, and approvals for risky actions are the controls for this risk, but the key keeps its full reach on any host you allowed.